`client.beta.messages.stream` is the Python method for streaming through client-side fallback, the beta Claude SDK middleware that retries refusals. It shares a `with` statement with a `BetaFallbackState`, which records the model that took over. `client` is an `Anthropic` client with the middleware.

```python
state = BetaFallbackState()

with (
    state,
    client.beta.messages.stream(
        model="claude-opus-5-5",
        max_tokens=1024,
        messages=[{"role": "user", "content": "How do I prevent buffer overflows in C?"}],
    ) as stream,
):
    for text in stream.text_stream:
        print(text, end="", flush=True)
    response = stream.get_final_message()
```

Some refusals go unretried in a stream, so the stop reason must be checked afterward.